**Which history-trimming options survive the switch?**

A city-simulation agent plays hundreds of turns and trims its history automatically. The team runs it on Claude Models on Google Cloud (Anthropic managed) and on the Claude API, and now wants to upload only new messages.

Message threads (beta, header `message-threads-2026-08-12`) do that on both platforms, but they accept just two context management forms:

- Context editing with `clear_thinking_20251015` and `keep: "all"`. Another `keep` value, a missing `keep`, or `clear_tool_uses_20250919` returns a 400.
- Compaction at a token threshold with `compact_20260112`, `pause_after_compaction` set to `true`, and no `instructions`. The default is `false`, so set it explicitly. Any other form returns a 400.

The compaction form is available on the Claude API, Claude Platform on AWS, and Claude in Microsoft Foundry, a list that doesn't include the team's Google Cloud deployment. An agent that needs an unsupported form sends the full conversation without `thread`.